The Plugins page in Claude is a single place to find, add, and manage plugins, skills, and connectors. It takes over from the three separate Skills, Connectors, and Plugins tabs. Along with the new page comes a new name: the entry once labeled Customize now reads Plugins in the sidebar, the chat menu, and settings. Free, Pro, Max, and Ultra plans already have this layout, while Team plans start receiving it on November 30, 2026, and Enterprise plans follow in the weeks after.